A person who prefers to pay for Claude a year at a time will not currently find that option on the Ultra plan. Monthly billing is the only subscription term that Ultra offers right now. An annual Pro subscriber who moves up to Ultra is therefore switching from a yearly subscription to a monthly one.